# Whiteboard scopes and account scopes compared

The granular OAuth scopes reference, granular-scopes.md, belongs to the oauth skill of the partner-built Zoom plugin in Anthropic's knowledge-work-plugins repository. It maps Zoom API endpoints to scope strings, and two neighbouring parts of it end their scopes in different ways.

| | Whiteboard Export, File, Import, Project, Settings | Zoom Account "Accounts" |
|---|---|---|
| Prefix | `whiteboard:` | `account:` |
| Unsuffixed scope | On every endpoint | Never listed |
| `:admin` scope | On every endpoint | On some endpoints |
| `:master` scope | Not listed | On every endpoint |

Whiteboard export illustrates the first column. The endpoint that creates an export lists `whiteboard:write:export` and `whiteboard:write:export:admin`. Downloading the export and getting its generation status each list `whiteboard:read:export` and `whiteboard:read:export:admin`.

Sub accounts illustrate the second column, including its unevenness. Three endpoints offer nothing but a `:master` scope: listing sub accounts (`account:read:list_sub_accounts:master`), creating a sub account (`account:write:sub_account:master`) and disassociating a sub account (`account:delete:sub_account:master`). Getting sub account details is different, because the reference gives it both `account:read:sub_account:master` and `account:read:sub_account:admin`.

Updating the account owner is another account endpoint with both suffixes: it uses `account:update:owner:master` or `account:update:owner:admin`.

In practice, the `:admin` form of a scope in those five whiteboard groups can be assumed to be listed, while an `:admin` form for an "Accounts" endpoint has to be checked endpoint by endpoint.